**Questions developers ask before building an orchestration mode on the Claude API**

*Which request field enables the mode?*
None does. An orchestration mode, meaning a session setting under which the model fans substantive work out to parallel subagents by default, is not a parameter of the Claude API. You assemble it from three documented parts: an effort level, a reminder delivered as a mid-conversation system message, and standing consent placed in the description of your orchestration tool.

*Does it unlock a higher effort tier?*
No. Requests use an ordinary documented effort value. Anthropic's Python example pairs `MODEL = "claude-opus-5-6"` with `EFFORT = "xhigh"`, and no hidden level sits above the documented ones.

*Is a beta header needed for the effort setting?*
Not in the way the example does it. Effort is set at the top level of each request, and that placement requires no beta header.

*Why not rewrite the `system` field when the mode changes?*
Leaving the top-level `system` field untouched keeps the cached prefix intact. The on and off signals travel as system messages inserted partway through the conversation.

*Will that work on any model?*
Mid-conversation system messages depend on support from both the model and the platform. Confirm that yours are supported before relying on this design.

*What stops the model from asking permission before each fan-out?*
Standing consent is meant to do that. The term refers to permission granted once and treated as continuing. The description of the orchestration tool, called Workflow in the example, states that for as long as the mode is on, the model should author and run a workflow for every substantive task without asking first. The system message only reports whether the mode is on; the permission itself is part of the tool's description.